Should a Java project define its Claude Managed Agents (beta) agents and environments in application code or in files? The recommendation is files: write the definitions down, keep them under version control, and sync them from the command line. In-code creation with the Anthropic Java SDK is reserved for situations that require programmatic provisioning. The Anthropic CLI command that performs the sync of those files is `ant apply`, after which the Java code starts sessions with the stored agent ID.